A solo lawyer reviews product launches for four startups in the same week. She wants facts from one client's engagement to stay out of the work she does for another.

The `matter-workspace` skill handles this. It belongs to the product-legal (Product Counsel) plugin in Anthropic's `anthropics/claude-for-legal` GitHub repository. A matter workspace keeps one client's or engagement's context separate from every other, so that context from one engagement doesn't leak into another. The skill describes itself as a thin file-management layer: it creates, lists, switches, closes and detaches these workspaces. It is meant for multi-client practitioners in private practice, whether solo, small firm or large firm.

With matter workspaces enabled in her configuration, she would give each startup's engagement its own workspace, named by a short identifier called a slug:

```
/product-legal:matter-workspace new acme-msa-2026
```